**After getting an inclusion proof for an Access Transparency event, I call the checkpoint endpoint separately to get a root to verify against. Is that the right flow?**

You can skip the second call. The response from `GET /v1/compliance/transparency_log/inclusion` (part of the beta transparency log on Anthropic's Compliance API) already contains a `checkpoint` string. A checkpoint is the signed statement that commits to every log entry so far, and this one is the latest signed checkpoint, the one the proof verifies against. It also carries the tree size, on its second line after the origin.

Two other fields help with sanity checks. `leaf_index` echoes the position you asked for, and `type` is always `transparency_log_inclusion_proof`. Together with `hashes`, the audit path, those are the four fields of the response.